**The speed note in the Claude Sonnet 5.6 system prompt: cost and control**

The speed note is a short piece of text that the Claude API adds to the system prompt for Claude Sonnet 5.6, giving the model its approximate writing speed. It is present even on requests that send no system prompt, and there is no request parameter that disables it. Its text is free of charge. It does occupy room, however, counting toward the context window and toward any task budget in use. Claude Sonnet 5.6 might bring up its speed or repeat the note in a response.